**Q: I assumed the Livestorm plugin for Claude was read-only, just for looking at webinar reports. Is that right?**

No, it makes changes as well as reading data. According to its listing in the Claude marketplace, the Livestorm plugin lets you create and update events, register and segment participants, and monitor engagement, all from Claude. The sample prompts on that listing show the write side clearly. One asks Claude to "Create a product demo event for next Wednesday with a morning and afternoon session", and another asks it to register 50 signups for Thursday's product webinar. Monitoring engagement is the observing part, while event creation, updates and registration act on your Livestorm data.